A developer adds a chat panel beside the summaries in a Claude-based meeting tool, and users can now get open-ended output from it. That small product decision changes the classification on Claude Platform, which sorts offerings into promptable and non-promptable. The same shift happens if users get open-ended output by rewording the summarization instructions themselves or by prompting edits to the finished summary. Only one of the three features needs to be present for a meeting recap to be a promptable offering.